`title`, `metadata` and `budget` are properties of a session in Claude Managed Agents (beta), and each has its own session-update path. They stand apart from the agent-configuration fields, of which only `tools` and `mcp_servers` can change after creation. The restriction to those two fields concerns the agent configuration and does not describe these three session properties. A budget's amount is expressed in cents, so "500" means $5.